**Request conventions in the Google Drive API v3**

The google-drive plugin in the anthropics/claude-tag-plugins repository includes a skill called google-drive-api, whose endpoint reference describes the Google Drive API v3. A few conventions apply before any particular endpoint is chosen.

Calls are addressed to `https://www.googleapis.com/drive/v3/`. Content uploads are the exception and use the path `/upload/drive/v3/` instead. Authentication travels in a bearer header on every call, and a content-type header is added whenever the body is JSON:

```
Authorization: Bearer ${GOOGLE_ACCESS_TOKEN}
Content-Type: application/json          # on any request with a JSON body
```

A second convention concerns the response. Drive returns a minimal set of fields by default, so the reference advises sending `fields=` on every request and naming exactly the fields that are needed. The wildcard `fields=*` is meant only for exploring and should never appear in a production loop.

The `GET /about` endpoint shows field selection well. It describes the current user, the storage quota and the import and export formats that Drive supports, and all four can be requested together:

```
GET https://www.googleapis.com/drive/v3/about?fields=user,storageQuota,exportFormats,importFormats
```

Shared drives bring a third convention. When a file lives in a shared drive, `supportsAllDrives=true` is passed on the per-file calls that accept it, which are get, update, copy, delete and download. The export method, `files.export`, does not take that parameter.